**Q: Our service account gets `permission_not_held` when it calls the Claude Messages API. Who can sort that out?**

An admin of your organization can. The Claude Messages API returns `permission_not_held` with HTTP status 403 when the user or service account that the request acts for is missing a permission that the request needs. The remedy is for an organization admin to give that user or service account a role that includes the missing permission.

To detect this case in code, check `error.details.error_code` in the response body from `POST /v1/messages`. The 403 status alone isn't enough, because other codes share it, such as `linked_billing_required` and `organization_media_urls_disabled`, and those have unrelated causes.